**A refused push and an outdated GitHub CLI in a Claude Code watch**

On Claude Code releases earlier than v2.1.331, a GitHub CLI (`gh`) below version 2.63 is one reason that Claude Code refuses a push while Claude watches a pull request for `/ship` or `/steward`. Running `gh --version` in your shell shows whether that applies. After updating `gh`, restart the watch, Claude's follow-up work on the pull request, by typing `/steward`. Whatever the cause, `gh pr view` prints the error that `gh` itself reports. The line that Claude Code shows for such a refused push is `gh couldn't say where the pull request's head and base stand`.